**Effort levels take over from `budget_tokens` on Claude Opus 5.6**

An effort level, passed as `effort` inside `output_config`, controls how much Claude Opus 5.6 thinks. It replaces the thinking budget that the model rejects, and it goes with the `"adaptive"` thinking type. The five levels are `"low"`, `"medium"`, `"high"`, `"xhigh"` and `"max"`. Begin with `medium`, then compare several levels on your own tasks instead of converting an old `budget_tokens` number. In the Python SDK:

```python
client.messages.create(
    model="claude-opus-5-6",
    max_tokens=16000,
    thinking={"type": "adaptive"},
    output_config={"effort": "medium"},
    messages=[{"role": "user", "content": "..."}],
)
```